While drafting a help-center article for a writing assistant, a developer types "nothing is ever kept" because the company's Claude API organization has zero data retention (ZDR). That sentence overstates the arrangement.

Two exceptions hold no matter which arrangement is in place, ZDR or HIPAA readiness. Anthropic may retain data where the law requires it, and it may retain data that its automated trust and safety systems have flagged. When a chat or session is flagged, Anthropic may keep the inputs and outputs for up to 2 years.

An accurate article would say that ZDR keeps prompts and responses from being stored at rest once the Claude API has returned its response, and would then state both exceptions along with the 2-year maximum for flagged content.